# What an MCP server offers a host

A Model Context Protocol (MCP) server can expose three main kinds of capability, and each serves a different purpose.

- **Resources** are file-like data that clients can read. The contents of a file or the response from an API are typical examples.
- **Tools** are functions that the LLM can call, with the user's approval.
- **Prompts** are templates written in advance to help users get specific tasks done.

The weather server in the MCP "Build an MCP server" tutorial (docs version 2026-07-28) concentrates on tools. It exposes two of them, `get_alerts` and `get_forecast`, and is connected to an MCP host, Claude for Desktop. That host was picked for simplicity, and an MCP server can connect to any client.

In the Python MCP SDK, tool definitions do not have to be written out by hand. The `MCPServer` class generates them from Python type hints and docstrings, which keeps tools easy to create and to maintain.

A tool can also carry annotations, which are hints to the host about how the tool behaves. Both weather tools only read data, and they read it from an outside service, the National Weather Service API. They share one set of annotations:

```python
from mcp.types import ToolAnnotations

WEATHER_TOOL_ANNOTATIONS = ToolAnnotations(
    read_only_hint=True,
    destructive_hint=False,
    idempotent_hint=True,
    open_world_hint=True,
)
```

With these hints a host can, for example, run the tools without asking the user to confirm every call. Annotations guarantee nothing, however, so a host should rely on them only when it trusts the server that supplied them.